**Q: If I'm sitting a pure UBE exam, I can leave community property out of my prep, correct?**

Correct, going by the `bar-prep-questions` skill in the Law Student plugin of Anthropic's claude-for-legal repository. It calls community property irrelevant on a pure Uniform Bar Exam (UBE), that is, an exam made up of the MBE, MEE and MPT with no state-specific content. The subject is tested on state-specific essays in California.

The skill names nine community property states: CA, TX, AZ, NV, NM, WA, ID, LA and WI. It also tells students to verify their jurisdiction's exam format and subject list against the NCBE's current outline before studying.